**A classifier on Claude Sonnet 4.6 that relied on steadier answers**

Suppose a ticket classifier runs on Claude Sonnet 4.6 with a reduced sampling temperature so that its answers vary less. Moving it to Claude API version `2026-10-21` ends that behavior: the field must be removed, and the new version offers nothing equivalent. The team can move the call anyway and drop `temperature`, or leave this particular call on version `2023-06-01`, where the lowered value is still accepted for that model.